**Q: How do I restrict Claude Code dynamic workflows on an Enterprise plan? What wins if settings conflict?**

Dynamic workflows, which run large engineering tasks in one Claude Code session, have three controls:

1. **Per group, by role.** On Enterprise plans with custom roles, grant or restrict the Claude Code dynamic workflows capability. This affects only members whose role is set to "Custom."
2. **Org-wide, in managed settings.** Add this line to `managed-settings.json`. It holds both before and after June 8, 2026, the default-on date:

```json
"disableWorkflows": true
```

3. **Org-wide, by toggle.** After June 8, 2026, an owner can turn Workflows off under Organization settings > Claude Code.

When managed settings and custom role permissions differ, the more restrictive one applies, user by user. If either disables workflows for someone, that person has no access.